**Configure Third-Party Inference… in Claude Desktop**

Configure Third-Party Inference… opens Claude Desktop's in-app configuration window, and it sits under the Developer menu (Developer → Configure Third-Party Inference…). To configure the app by hand for Google Cloud's Agent Platform on the Google managed service, go to the window's Connection section and set Inference provider to Vertex AI. Vertex AI is the former name of Agent Platform. The credentials card and the model list are filled in after that.